If Claude Code asks again about a project's MCP (Model Context Protocol) server that already has an approval entry, compare the spelling in that entry with the server's real name. A differently spelled entry triggers a new request, because matching became exact on November 12, 2026, in Claude Code 2.1.323. The servers affected are the project-level ones, which are configured in `.mcp.json`.